**Q: How are variables and variable groups laid out in the Zoom Contact Center API?**

Each has a collection path and an item path, as the endpoint inventory in the Zoom plugin of Anthropic's knowledge-work-plugins repository shows. GET `/contact_center/variables` lists variables (operation ID `variables`) and POST creates one (`createVariable`). At `/contact_center/variables/{variableId}`, GET reads a variable (`variableGet`), PATCH updates it (`variableUpdate`) and DELETE removes it (`variableDelete`).

Variable groups follow the same pattern. GET and POST `/contact_center/variables/groups` list and create groups (`listVariableGroups`, `createVariableGroup`). At `/contact_center/variables/groups/{variableGroupId}`, GET, PATCH and DELETE read, update and delete a group (`getAVariableGroup`, `updateVariableGroup`, `DeleteGroup`).